**What's the gem called for Anthropic's Ruby SDK? I keep wanting to type `claude` or `anthropic-sdk-ruby`.**

Neither of those is it. On RubyGems, the Anthropic SDK for Ruby is published under the name `anthropic`, one lowercase word, and its listing is at rubygems.org/gems/anthropic. The longer name you have in mind, `anthropic-sdk-ruby`, belongs to the `anthropics/anthropic-sdk-ruby` repository. The short name is what goes in your Gemfile and also what you require in code:

```ruby
# Gemfile
gem "anthropic", "~> 2.25.0"
```

```ruby
# application code
require "anthropic"
```

With the gem loaded, your Ruby application can reach the Claude API through `Anthropic::Client`.